Silent loss of thinking blocks in the Claude API becomes visible once a request opts into a beta. Without `anthropic-beta: thinking-binding-controls-2026-08-01`, a Messages API response says nothing about replayed blocks that the preserved-thinking checks removed. Adding the header makes each response from any thinking-capable model carry the report in its body, at the top level next to `usage`. That report is named `input_transformations`, and it is the surface that serves as the contract for drops.